Payment stays with the retailer when it builds a customer-facing agent from Anthropic's reference code, and the retailer may use the checkout it already has or an agentic payments provider. Anthropic does supply integration points for the catalog, the cart, checkout, customer preferences and order history. This division applies to the shopping agent in Anthropic's commerce blueprint, an agent that sits within the company's own app or website.